Managing several Claude deployments at the same time was the problem that Anthropic addressed with a Console release dated September 10, 2024. A developer might run Claude in more than one environment or for more than one use case, and the release aimed to make handling all of these more efficient. The feature that Anthropic added to the Anthropic API Console for this purpose is called Workspaces.